A property management company sorts tenants' repair requests with Claude, through Claude Models on Google Cloud (Anthropic managed), the Claude API run by Anthropic and reached through a Google Cloud project. The model ID was written into a config file at launch. The developer keeps a personal spreadsheet of forum rumors about which models might disappear, and guesses at what to switch to.

The concern is reasonable: Anthropic regularly retires older Claude models as safer and more capable models launch. Guessing isn't needed, though, because Anthropic publishes a list of all API deprecations along with recommended replacements. It is the Model deprecations page, at platform.claude.com/docs/en/about-claude/model-deprecations.

The developer can drop the spreadsheet, look up the configured model on that page, and, if it is listed as deprecated, plan the move to the replacement recommended there.